**Q: I'm fairly new to this. Swapping one API method for another sounds like find and replace. Why did Spotify's migration scripts get so big?**

The same method shows up in code in many forms. Niklas Gustavsson, Spotify's Chief Architect and VP of Engineering, explained that even switching out a single method in an API becomes complicated when it can be called in five different ways, for example in a lambda, depending on what the code looks like. A deterministic script must handle each form explicitly, so each of Spotify's migration scripts turned into thousands of lines covering edge cases.

Boris Cherny, creator of Claude Code, added another case in the same Office Hours conversation: if someone aliases an API to a variable, the script now needs variable and state tracking to follow it.